Heavy document formats are materially slower to produce than markdown, so an advisor first receives an alternative-investments brief as a markdown file and gets .docx or .pdf only on request. One situation delays even the offer: an open same-date data conflict. Claude asks the blocking question about that conflict before anything else in its close and holds the conversion offer until the advisor replies, because drafts are not converted. Both rules are set by /alts-brief, a skill in Anthropic's Claude for Financial Advisors plugin.